After running a lunchtime training session on March 12, 2026, an enablement manager wants to see which connected tools employees used through Claude on that one day.

The `date` query parameter of the Claude API's beta Get Connector Usage endpoint selects a single day. It is optional and takes a UTC date in YYYY-MM-DD format:

```
GET /v1/organizations/analytics/connectors?date=2026-03-12
```

Because the day is defined in UTC, it may not line up with the office's local calendar day. The earliest accepted value is 2026-01-01, so a session held in 2025 cannot be examined this way. A request uses either `date` or `starting_date`, the parameter that begins a multi-day range, and never both. The manager's organization must be on a Claude Enterprise plan, and the API key needs the `read:analytics` scope.